A robotics coach with a Windows laptop has two boards on the desk, an older one from the club's drawer and a new pocket keyboard model. He wants to know whether either needs extra software before the computer can talk to it.

According to the m5-onboard skill, part of the cwc-makers plugin in Anthropic's claude-plugins-official repository, that depends on how the board connects. UART-bridge M5Stack boards (Basic, Fire, Core2 and StickC) need the CH9102 USB-UART driver, and on Windows it is a manual install because WCH does not publish a winget manifest. Native-USB ESP32-S3 boards (Cardputer, Cardputer-Adv and CoreS3) enumerate as composite USB-CDC devices using Windows' in-box drivers and need no extra install. If his older board is a Core2, he installs the driver by hand for it, while the Cardputer-Adv needs nothing added.